An analytics developer at a furniture retailer keeps forty reference files describing the data warehouse: sales, returns, shipping, staffing and more. Her current code guesses by keyword which files to attach to each question, and usually attaches too many.

Agent Skills on Claude Platform offer on-demand file access for this. A Skill is a directory on Claude's virtual machine, and Claude reads just the files a given task requires. A Skill can include dozens of reference files without loading them together.

She puts the forty files in one Skill and references them from `SKILL.md`, its main instruction file. When a manager asks a question that needs only the sales schema, Claude loads that single reference file using bash. The other thirty-nine stay on the filesystem at a cost of zero tokens.